**The azure-ad-b2c-to-descope skill**

`azure-ad-b2c-to-descope` belongs to the Descope plugin in the Claude marketplace. It is to be used whenever anyone asks about migrating from Azure AD B2C, which stands for Azure Active Directory B2C, to Descope. The skill's description covers both a developer doing the migration themselves and a technical lead evaluating the move.